A developer helping a furniture maker pull a dozen deals out of Zoho CRM writes a short query, gets a syntax error, and starts hunting for a misspelled field.

The query, in Zoho's COQL query language, was:

```
select Deal_Name, Amount from Deals limit 12
```

It fails with `SYNTAX_ERROR: missing clause`. Anthropic's Small Business plugin explains the cause in `crm-of-record.md`: every COQL query needs a `where` clause, and this one has none.

The file tells skills to add a permissive clause rather than assume the query is malformed. For deals it offers `where Amount > 0`:

```
select Deal_Name, Amount from Deals where Amount > 0 limit 12
```

Its other example of a permissive clause is `where Lead_Status != 'Not Qualified'`, which uses Zoho's lead status field. In the plugin, selective Zoho queries of this kind run through `executeCOQLQuery`.